**Q: I'm new to the claude-for-manufacturing plugin. Do its skills open my raw ERP and MES exports themselves, or do they work from something else?**

Mostly from something else. In Anthropic's claude-for-manufacturing plugin (in the anthropics/claude-plugins-official repository), the `data-consolidate` skill emits one working file called the consolidated dataset, and the contract for that file says every data-dependent skill reads it rather than the raw sources. Three skills also read a raw export: `root-cause-capa`, `ncr-writeup` and `daily-production-report`. The contract calls both halves deliberate. The dataset is the default source but not the only one, because a few things, such as sensor traces and measurements exactly as recorded, have to come from the original export.